`display_name` is a read-only String attribute of the `anthropic_rbac_role` data source in the Anthropic Terraform provider. It holds the name of the RBAC (role-based access control) Role. When the role is built-in, the value is Anthropic's name for the access that the role grants. Anthropic may change this name, so the schema advises storing the role's `id` to keep a lasting reference to it.